# Code review: a tool loop that enables Resumable Messages

These comments concern an agent loop that calls `claude-opus-5-6` with Resumable Messages, the Claude API beta (header `resumption-2026-10-08`) that continues a paused turn from a resumption token. The loop uses client tools, which the application executes, and server tools, which the API executes.

**The loop parses tool input from every response.** A turn can pause partway through a client tool call, and that partial call should never be parsed or run. Skip it and resume.

**Results are attached while the turn is paused.** During a pause, complete `tool_use` blocks travel back with the rest of the complete blocks, and without any `tool_result`. Execution belongs at the point where `stop_reason` is `tool_use`.

**Only the last response is scanned for calls.** The last response might have none. Suppose the first response held two complete calls and then paused, and the second ended with `tool_use` but contained no call. Both earlier calls still need to run, unless they are skipped calls.

**The token is sent along with tool results.** Drop it from that request. Results go in a new `user` message, one `tool_result` per executed call, with `resumption` still enabled.

**The `pause_turn` branch looks for an incomplete block.** Such a response has none. Read `stop_details.resumption` and resume with the token, after which the API runs the server tool calls that have no result, apart from skipped calls.

**The first container ID is cached for good.** When responses return a `container` object, the latest ID must go on every resuming request.

**The SDK fallback middleware is still installed.** It errors on requests that enable Resumable Messages. Switch to server-side fallback where available.